The Rust track of the Model Context Protocol (MCP) tutorial "Build an MCP client", in docs version 2026-07-28, lists three prerequisites. Rust and Cargo must be version 1.88 or newer. An Anthropic API key is needed, since the finished chatbot sends its queries to Claude. There must also be an MCP server for the client to connect to, and that server can be a Python script, a Node.js script, or a standalone executable. The server does not have to be written in Rust.